Tomás manages engineering tooling and has a worry: Claude Tag, Claude in his team's Slack, can reach a repository from the marketing channel. He tightened the list of people allowed to address it, yet the repository is still reachable.

He changed the wrong one of three settings that are easy to confuse:

- **Who can invoke it:** the Who can tag Claude row on the Claude Tag page decides which people can address Claude Tag at all.
- **Where it answers:** each scope's enable switch, its Claude Tag version and its guest setting decide which channels and workspaces respond. A scope is Slack as a whole, a workspace or a channel.
- **What it can touch:** access bundles bound to scopes govern credentials and repositories.

Of these, only access bundles control credentials. Tomás needs to review the bundles bound to the marketing channel and the scopes above it.